Rafael, a travel agent comparing hotels across many Firefox tabs, wanted to know exactly which browser actions an AI assistant could perform for him. The Firefox Control plugin in the Claude marketplace lists eight tools:

```
open-browser-tab
close-browser-tabs
get-list-of-open-tabs
get-recent-browser-history
get-tab-web-content
reorder-browser-tabs
group-browser-tabs
find-highlight-in-browser-tab
```

Five of them handle tabs: opening, closing, listing, reordering and grouping. `get-recent-browser-history` covers pages he visited recently, `get-tab-web-content` gets a tab's web content, and `find-highlight-in-browser-tab` is the one for page search. Reading webpage content still depends on Rafael's explicit consent for each domain, given through browser-side permissions.